A backend developer likes everything about Claude Code's defaults except one gap: her shop requires docstrings and type hints in Python. She is about to write a whole system prompt from scratch just to add that sentence, which would make her responsible for replacing the tool guidance and safety instructions.

The Claude Agent SDK has a lower-risk option. The `claude_code` preset is the system prompt that the Claude Code CLI uses, and its `append` property adds custom instructions after it while preserving all built-in functionality. In TypeScript:

```typescript
const options = {
  systemPrompt: {
    type: "preset",
    preset: "claude_code",
    append: "Always include detailed docstrings and type hints in Python code."
  }
};
```

In Python:

```python
from claude_agent_sdk import ClaudeAgentOptions

options = ClaudeAgentOptions(
    system_prompt={
        "type": "preset",
        "preset": "claude_code",
        "append": "Always include detailed docstrings and type hints in Python code.",
    }
)
```